# Walkthrough: connecting a cluster to Claude Science from a compute node

Claude Science (beta) connects to a server, lab machine, or cluster when you run the **Add compute** command on it. Some clusters don't let programs keep running on the login node. On those, run the command inside a job.

**Start the job.**

```bash
srun --pty bash -l
```

Run the **Add compute** command in that job. Two limits apply: the compute node must have internet access, and the connection lasts only until the job ends.

**Check the firewall.** If the machine sits behind one, outbound HTTPS has to be allowed to `api.anthropic.com`, `platform.claude.com`, `claude.ai`, and `downloads.claude.ai`. Package installation adds `pypi.org`, `files.pythonhosted.org`, `conda.anaconda.org`, `cran.r-project.org`, `github.com`, and `*.githubusercontent.com`. When the firewall can't be opened to these sites, use an SSH connection instead.

**Recover a missing machine.** Suppose the cluster doesn't show up in the list of machines, or it stops responding. Run the **Add compute** command on it once more, and verify that the sign-in on the cluster used the same Claude account and the same organization that you're using in Claude.

**Correct a wrong account.** If the accounts don't match, signing out of Claude Code on the machine leaves the account as it was. Rerun the **Add compute** command with this flag at the end:

```text
--switch-account
```